**Q: Anthropic's computer use reference implementation ships some extra debugging apps. My understanding is that they're optional and I can build an integration without them. Correct?**

Correct. There are three side utilities: a trajectory viewer for stepping through a recorded run, a tool debug panel for exercising each tool individually, and a localization playground for checking where the model points on an uploaded image. None is required to build a working integration.

Anthropic suggests reaching for them, before adding logging, when something misbehaves and you can't tell whether the problem lies in your harness, your screenshots, or the model. They are debugging aids for times when the default feedback loop of logging, re-running and reading transcripts isn't fast enough.